**Does the Claude Console's Usage page show anything beyond token and request counts?** *I only ever glance at it. Now we're planning for growth and I need to pick limits to ask for.*

It does. Alongside the token and request charts, the Usage page (platform.claude.com/spending/api-usage) has two separate rate limit charts, one for input tokens and one for output tokens. Each shows metrics for a given Claude API rate limit, such as the limit for one model.

For planning, they help with four things: seeing how much headroom remains for growth, spotting when you might be at peak use, working out which rate limits to request, and learning how your caching rates could improve. Look at them before you submit an increase request.